**Preparing listing images for an MCP App**

Between three and five PNG files, each 1000px wide or wider, illustrate an MCP App (a remote MCP server with interactive UI) in the Claude Connectors Directory. Any aspect ratio works, and mobile needs no assets of its own because a single batch serves all surfaces. The author leaves the prompt out of every image, shows just the app response, and supplies the paired prompt as separate text. Videos and GIFs are refused. These images are the listing's carousel screenshots.